`tabs` is the array inside a `browser_state` block, the block that reports the caller's browser state after a browser toolset member call in the Claude API's beta Messages endpoint. It lists every tab open in the browser once the call is over, as a full inventory and not as a delta. The array holds at most 100 entries and may be empty. If it has any entries, exactly one of them carries `active: true`.

```json
{"type": "browser_state", "tabs": []}
```